**Since the PR review crew sandboxes everything, I figure it's fine to run on my everyday machine, where I keep credentials in files. Any problem with that?**

There is one. The claude-quickstarts pull request review crew runs every agent command and every test inside `bubblewrap`, with no network and no key, but those commands can still read files that your user can read. A credential stored in such a file is within their reach. For that reason, the project's README says to run the crew on a machine or CI runner with no secrets in files.